**Will Claude infer that I want extras?**

*Surely "Create an analytics dashboard" implies a polished, full build? I'd rather not spell out the obvious.*

Spell it out. With current Claude models, including Claude 4.6 and later models and Claude Haiku 4.5, you should explicitly request anything beyond what the task strictly requires instead of relying on the model to infer it from a vague prompt. Your one-line prompt is the less effective version. This one is more effective:

```text
Create an analytics dashboard. Include as many relevant features and interactions as possible. Go beyond the basics to create a fully-featured implementation.
```

The two added sentences state the scope that the short prompt left unsaid.